# Worked Example: Following One User's Audio in the Zoom Video SDK for Web

Consider a user in a browser session built on the Zoom Video SDK for Web. The app listens to `current-audio-change`, the event for changes in local audio state, as described in the events reference of the partner-built Zoom plugin in Anthropic's knowledge-work-plugins repository.

```typescript
client.on('current-audio-change', (payload: {
  action: 'join' | 'leave' | 'muted' | 'unmuted';
  type?: 'computer' | 'phone';
  source?: MutedSource | LeaveAudioSource;
}) => {});
```

**Joining.** The user joins audio, so `action` is `join`. The optional `type` field can say whether this is `'computer'` or `'phone'` audio. If the browser blocks audio autoplay, a separate event named `auto-play-audio-failed` fires with no payload.

**Talking.** As the local audio level moves, `current-audio-level-change` delivers a numeric `level`.

**Being muted.** The host mutes everyone, which makes `action` equal `muted`. The optional `source` field explains the cause, and the value for this case is `passive(mute all)`. Had the host muted only this user, the value would be `passive(mute one)`, and a user's own action is reported as `active`.

**Talking again.** The user speaks without noticing the mute. When that is detected, `speaking-while-muted` fires, and it has no payload either.

**A request from the host.** The host asks the user to unmute, and `host-ask-unmute-audio` fires. Its `reason` is `'Unmute'`, `'Spotlight'` or `'Allow to talk'`.

**Unmuting.** Once audio is unmuted, `current-audio-change` reports the action `unmuted`. A `source` of `active` attributes this to the user, while plain `passive` means that the host unmuted the user.

**Leaving.** When the user leaves audio, `action` is `leave`.